Some tasks require acting inside a website: reading what is on the page, pressing buttons, filling in text, and moving from one site to another. To have Claude do those things for you in your browser, install the Chrome extension called Claude in Chrome. One such job is getting ready for tomorrow's meetings, where Claude reads your calendar and email directly in Chrome and cross-references attendees, threads, and meeting details.